A Rust game engine developer, Ingrid, has dozens of methods named `update`. When she asks Claude Code who calls one particular method, a text search returns every match with the same name. She also wonders whether a smarter lookup could alter her files.

Code navigation through a code intelligence plugin addresses both points. The plugin connects Claude Code to a language server, and Claude gets a tool called `LSP` (for Language Server Protocol) that looks symbols up through that running server. Definitions and references are then found by symbol instead of by matching text. The `LSP` tool is read-only, so a lookup changes nothing in her code.

Ingrid installs `rust-analyzer`, a rustup component, and then enters `/plugin install rust-analyzer-lsp@claude-plugins-official` at the Claude Code prompt. She uses a terminal session, because cloud sessions offer no such navigation.